Beyond simple lookups, the Rate Limits API in the Claude Platform Admin API serves three operational tasks. Headroom review compares its configured limits with past usage taken from the Usage and Cost Analytics API. Auditing checks that workspace overrides, meaning limit values stored on a workspace, match what provisioning automation expects. Management from code sets and clears each workspace's limits from that automation, with no editing in the Claude Console.